A freelance investment researcher hears from a colleague that Claude can search Rystad Energy's reports. He has no relationship with Rystad himself and wonders whether adding the connector is enough to get started.

It is not enough. Ask Analytics, the connector that links Claude to Rystad Energy's analytics library, requires an active Rystad Energy subscription, and that subscription must carry the Ask Analytics entitlement. Both conditions apply, so a subscriber without the entitlement does not meet the requirement either. Users who do qualify sign in with their existing Rystad credentials. His colleague, whose firm subscribes with the entitlement, uses the same login she already has for Rystad, while the freelancer would first need such a subscription.